**I added a plugin marketplace to Claude Code months ago, before our company tightened its rules. I assumed it was grandfathered in, but it stopped updating. Why?**

Existing marketplaces aren't exempt. Claude Code applies the organization's marketplace policy on every refresh, not only at the moment you first add a source. A marketplace that you registered before the policy became more restrictive therefore stops refreshing too.

The policy lives in two managed settings that your administrator controls: `strictKnownMarketplaces`, an allowlist of sources, and `blockedMarketplaces`, a blocklist. When an update is refused, you see `Marketplace source '<source>' is blocked by enterprise policy`. To get updates again, ask your administrator to allow that source. You can also add one of the allowed sources that the message lists.